Company-wide and per-workspace Claude caps land in the same queue at a food-truck menu translator, and the consumer drops every workspace message for lacking an `id`.

The two entry kinds in the Rate Limits API are shaped differently, and the top-level `type` tells them apart. Organization entries have `"type": "rate_limit"` and an `id`. Entries from `/v1/organizations/workspaces/{workspace_id}/rate_limits` carry `workspace_id` and `rate_limit_id` instead, as in this excerpt:

```json
{
  "workspace_id": "wrkspc_01JwQvzr7rXLA5AGx3HKfFUJ",
  "rate_limit_id": "rlt_016qriyigbdebqkzhMujdHkX",
  "type": "workspace_rate_limit",
  "group": {
    "type": "model_group",
    "id": "rlg_01Kd5wMv8nSq2LcXy6tRfJ4b",
    "display_name": "Claude Opus 4.x"
  }
}
```

In the example responses, the matching organization entry has `id` `rlt_016qriyigbdebqkzhMujdHkX`, equal to this `rate_limit_id`, and its `group` object and `models` list are identical. The consumer should branch on `type` before reading identifiers. Both endpoints require Admin API credentials.